**The `cost` object in Get Cost By Dimension rows**

Every row returned by the Claude API's beta endpoint `GET /v1/organizations/analytics/cost` has a `cost` object. Its `amount` is the figure after discounts and before credits, and its `list_amount` is the list price before discounts. Both are strings in fractional cents (minor units), not dollars. The `currency` field is currently always `"USD"`. In this illustrative object, `amount` equals $12.505 and `list_amount` equals $15.00.

```json
{
  "amount": "1250.5",
  "currency": "USD",
  "list_amount": "1500",
  "requests": 42
}
```